**Q: Before the ad-manager skill puts a new ad live, I get to see the whole thing as customers will, correct?**

Correct. The Change Playbook of the ad-manager skill in Anthropic's small-business plugin calls publishing a new ad the highest-risk action in the skill, because the ad is public, carries the owner's brand and begins spending money the moment it goes live. Before asking for approval, Claude is told to show the complete ad exactly as it will appear: headline, body, image or brief, destination link, call to action, audience and budget. The approval block for a new ad includes these lines:

```
Headline:    <exact text>
Body:        <exact text>
Image:       <the Canva asset, or the brief if Canva is not connected>
Goes to:     <exact destination URL>
```